**When the Zoom REST API is the recommended choice**

The Zoom REST API is preferred over Zoom's GraphQL API in five cases listed by the GraphQL reference of the partner-built Zoom plugin for Claude. The first is needing access to all 600+ endpoints, since GraphQL coverage is incomplete. The others are building simple CRUD (create, read, update, delete) applications, requiring HTTP caching, having a team unfamiliar with GraphQL, and treating production stability as critical, because GraphQL is beta.